Telemetry from Claude Code already reaches Amara's collector, but she can't break usage down by repository, by installed release or by how sessions were launched. She had begun asking developers to fill in a spreadsheet.

Those OpenTelemetry attributes exist in Claude Code but are off by default, and each group has its own variable:

```bash
export OTEL_METRICS_INCLUDE_VERSION=true
export OTEL_METRICS_INCLUDE_ENTRYPOINT=true
export OTEL_METRICS_INCLUDE_REPOSITORY=true
```

The first variable adds `app.version`, the current Claude Code version. The second adds `app.entrypoint`, which records how the session was launched. The third adds `vcs.repository.url.full`, `vcs.owner.name`, `vcs.repository.name` and `vcs.provider.name`, which Claude Code derives from the repository's `origin` remote. The repository attributes require Claude Code v2.1.269 or later, and they are omitted when a session has no `origin` remote.